ShipHero MCP, a plugin in the Claude marketplace that connects Claude to a ShipHero account, lets a user ask Claude to check several kinds of ShipHero records. Claude can look up inventory by SKU, review orders that are still unfulfilled, investigate holds and track shipments. It can also check purchase orders and returns.